**A panel meant to show the agent's reasoning stays empty**

An interface for Claude Managed Agents might reserve space for the agent's thoughts and try to fill it from the session's event stream. The space stays blank, and this is expected even though extended thinking is on by default in sessions. The stream reports that thinking is progressing, but the events that report it hold no thinking content. Those events are named `agent.thinking`, and they suit an activity indicator better than a text panel.